An observability engineer already runs a collector for her company's services and wants terminal coding sessions to show up on the same dashboards. In the Enterprise Admin Console, under **Organization settings > Desktop 3P**, the **Telemetry & updates** page has **OTLP endpoint** and other OTLP fields. With those filled in, Claude Code in the terminal sends OpenTelemetry data to the organization's collector. Adjusting **Desktop telemetry export level** won't change what arrives from those sessions, because that field has no effect in the terminal. A related switch lives on a different page. **End-user attribution** is on the **Appearance** page, and when it's off, the data sent to the collector leaves out `enduser.id`. If her per-developer charts depend on that attribute, she keeps the switch on.